**Q: Checking my understanding of Claude for Manufacturing: if I run `daily-production-report` by itself, it saves a page and doesn't publish anything. Correct?**

Correct. The `daily-production-report` skill saves the report page to `report-output/`, and the chat reply is a summary of about 150 words that names that page. When the skill is run alone, it never publishes. In that case the skill tells Claude to end with the placement line, "save it over yesterday's". The full report is therefore in the saved page, and the reply is the short version that points to it.